Two lines of good news printed, then the terminal went quiet. The on-call engineer at a podcast network, updating the software that lets Claude search the episode archive, wonders whether two out of three is close enough to continue.

It isn't. The cosign verification script for an MCP tunnel release in Claude Enterprise checks the Helm chart, the `tunnel-gateway` image and the `tunnel-client` image, and it prints one `Verified` line for each artifact whose signature and provenance both pass. The count decides what happens:

- **Three lines:** deploy by those digests. A team that uses a private registry copies the release to it.
- **Fewer than three:** don't deploy the release.

With two lines, the engineer leaves every file unchanged, finds the fix for the failed verification, and proceeds only once all three artifacts report `Verified`.